`mcpTools(tools, mcpClient)` is a beta helper in the Anthropic TypeScript SDK that prepares Model Context Protocol (MCP) tools for `anthropic.beta.messages.toolRunner()`, the method that passes the model's inputs to the right tool and sends results back. Its arguments are the tool list from `listTools()` and the connected MCP client:

```typescript
import { mcpTools } from "@anthropic-ai/sdk/helpers/beta/mcp";

const { tools } = await mcpClient.listTools();
const finalMessage = await anthropic.beta.messages.toolRunner({
  model: "claude-opus-5-6",
  max_tokens: 1024,
  messages: [{ role: "user", content: "Use the available tools" }],
  tools: mcpTools(tools, mcpClient)
});
```